The pitch-deck skill of Anthropic's Pitch Agent plugin gives a typical structure for four slide types in its `formatting-standards.md` reference. Market definition slides use label boxes with bullet content plus commentary sections. TAM/sizing slides, where TAM means total addressable market, use metrics callouts, data tables and key takeaways. Competitive analysis uses comparison tables or matrices, and financial summaries use charts with supporting data tables.